# Briefing: The Dash0 Plugin for Claude Code

**What it is.** Dash0 is a plugin listed in the Claude plugin marketplace on claude.com, at `https://claude.com/marketplace/plugins/dash0`. The listing names its maker as Dash0, so the plugin and its developer share one name. Its stated purpose is "OpenTelemetry observability for Claude Code sessions."

**Terms.** Observability means being able to see what a running system did from the data that it emits. That emitted data is called telemetry. OpenTelemetry, abbreviated OTel, is an open standard for producing and sending telemetry, and a trace is a record of the operations that made up a piece of work.

**What it records.** According to the marketplace listing, the plugin captures four kinds of information from a Claude Code session:

1. Tool calls
2. LLM invocations, meaning calls to the large language model
3. Token usage
4. Errors

All four are captured as OTel traces.

**Where the data goes.** A backend is the system that receives telemetry. The listing gives two options for it in one sentence: "Send telemetry to Dash0 or any OpenTelemetry-compatible backend." Dash0 is therefore one possible destination for the traces, and the plugin is not limited to it. The condition for any other destination is that it be compatible with OpenTelemetry.